**I upgraded one of my Claude projects, so now I have the original and a new one. My understanding is that the chats are full copies at this point, so removing the original is harmless cleanup. Correct?**

No, keep the original. If you delete the original project after upgrading it, its chats are permanently deleted, and they disappear from the new project too. The chats you see in the new project don't survive the deletion of the project they came from.

There is also no way to undo the mistake. Deleting a Claude project is permanent, and a deleted project can't be restored, nor can its chats, files, or instructions.